Two `/claude-api` commands cover moving an existing project to Claude Sonnet 5.6. The first has Claude check what would break and tells it to leave the code alone:

```text
/claude-api list what breaks moving to claude-sonnet-5-6. Don’t edit code.
```

The second has Claude perform the migration itself:

```text
/claude-api migrate this project to claude-sonnet-5-6
```

Both name the target by its model ID, `claude-sonnet-5-6`.